**Planning repairs when causes pile onto one request**

Older request-building code tends to rewrite history in more than one place, so a single Claude API call may contain several causes of preserved-thinking breaks. That overlap is normal on models with the check, such as Claude Fable 5.1. Planning by pattern is then too coarse. Take the pair of requests where each conversation first broke and compare them with `prefix_diff.py`. Put the results in priority order and write one code change per result. Each of those results is called an attribution line.